Priya is testing a Claude Code mod, a plugin whose JavaScript hooks draw in the Claude Code interface. Her pane has a counter that she saves with `$.store.set('count', count)`. She wants to watch it start from zero again, but after every restart the number comes back at 47.

Restarting can't help, because `$.store` is a key-value store that persists between sessions on her machine, and her `session.start` hook reloads the value. The mod has to remove the key by calling `$.store.delete('count')`. A reset button, built inside the pane's `ui.render` hook, can do that and also zero the module-level variable that the pane displays:

```javascript
const { Button } = $.ui.resolve(e)
const reset = Button({
  key: 'reset',
  label: 'Reset',
  onPress: async () => {
    count = 0
    $.ui.invalidate('ui.render')
    await $.store.delete('count')
  },
})
```

She adds `reset` to the children of the pane's `Box`.